Elin, a data engineer, is about to add a step to a data pipeline. The Qodo Skills plugin is installed in her Claude Code setup, but she does not remember what to say so that her team's coding standards are enforced, or when to say it.

Either of two phrases works:

```
get qodo rules
```

```
load coding rules
```

The timing is before writing or modifying code, so Elin says one of them first and then begins the change. The plugin's get-qodo-rules skill fetches her team's coding standards from the Qodo API and applies them during code generation, refactoring and review tasks. This order fits the plugin's purpose of letting developers enforce repository-specific rules before they commit.